Marco, who runs a small data science team, is reading about Anthropic's "Picking the Right Model" workshop at Code with Claude. He wants to know what happens in the room and what is left for him to do afterward.

The workshop has two phases. Phase 1, the audit, is a take-home: attendees point a checklist at their own eval suites after the conference to find reliability problems. Phase 2, the sweep, is the live exercise, in which participants run an eval across models, thinking and effort settings together during the session.

The audit is not done live, but the workshop README gives a reason to do it: "A sweep is only as trustworthy as the eval underneath it." For Marco, that means the comparison produced in the live sweep depends on the eval, and checking that eval is his homework.